A case-review tool needs three screens: a list of employee conversations with Claude's desktop apps, a detail card, and the full conversation. Its developer had planned to ask employees to paste in their chats. For Claude Enterprise organizations, the Compliance API serves local sessions (conversations run on users' machines) through three read-only endpoints that line up with those screens:

```
GET /v1/compliance/apps/sessions/local
GET /v1/compliance/apps/sessions/local/{session_id}
GET /v1/compliance/apps/sessions/local/{session_id}/messages
```

The first lists session metadata. The second retrieves the metadata of a single session. The third returns that session's transcript: the user prompts, assistant responses, and tool calls and results. The tool takes an `id` from the list and substitutes it for `{session_id}` in the other two.

All three need a Compliance Access Key with the `read:compliance_user_data` scope. An Admin API key (`sk-ant-admin01-...`) gets 403 Forbidden.